# Fidelity and gaps in reconstructed transcripts

When Claude Code or Cowork runs on a user's machine, the client makes a series of Claude API calls. The Compliance API calls this a local session and rebuilds its transcript from those captured calls at `GET /v1/compliance/apps/sessions/local/{session_id}/messages`. Access is limited to Claude Enterprise organizations, and coverage of some products is in beta.

Text is preserved closely. User prompts, assistant text, tool calls, and the text portions of tool results arrive as sent, changed only by size truncation. This fidelity extends to anything sensitive in that text: no masking is applied to URLs, credentials, or personal data, so the transcript itself must be treated as sensitive.

Because the reconstruction follows what the client sent, the `user` role covers more than typed prompts. A project instruction file such as `CLAUDE.md` appears as ordinary user-role content. Skill content is present when the client sent it as message content, and it looks the same as any other user text.

Non-text material is handled differently. Take a turn that uses web search. The `tool_use` block remains, and its `input` holds the search query. In the matching `tool_result`, the search results are non-text items, so a single entry of the form `[N non-text item(s) not shown]` replaces them and the block's `truncated` field is `true`. Output from the code execution tool is treated the same way, with the submitted code still visible in the call's `input`.

The answer that follows keeps its words but loses its citation metadata. The source citations are omitted, the text is returned, and that `text` block carries `truncated` set to `true`. A reader of such a turn can therefore see what was searched for and what the assistant said, but not the results or which of them were cited.